Nine chapters, each made of one lesson and its exercises, form the body of Anthropic's course on writing prompts for Claude, and an appendix of more advanced methods follows them. The starting point is `01_Basic Prompt Structure`, and the material is meant to be taken in chapter order from there. This layout belongs to the Prompt Engineering Interactive Tutorial in the GitHub repository anthropics/courses.